Outside Amazon Bedrock, declaring the older `computer_20251124` tool in a request to Claude Mythos 5.2 or Claude Fable 5.2 ends in a 400 `invalid_request_error`. Bedrock alone still takes that tool for these models, provided an InvokeModel request body lists the beta value as shown:

```json
{"anthropic_beta": ["computer-use-2025-11-24"]}
```

On every other platform, the way to give these two models computer use is the toolset named `computer_toolset_20260801`.